# Decision Guide: Using GleanMark With or Without an Account

The GleanMark plugin, available through the Claude marketplace, lets Claude search USPTO (United States Patent and Trademark Office) trademarks live, screen for conflicts, and research office actions and matters before the Trademark Trial and Appeal Board (TTAB). Whether you need to sign in depends on what you want done.

**If your work is public research, no account is required.** GleanMark's listing offers these examples of what you can ask Claude:

- Is a name already taken in a category?
- Who owns a mark?
- How often does an owner oppose other applications?
- Why was an application refused?
- How many applications were filed in a year?
- Who are the top filers in a class?

**If you want knockout searches or your own records, sign in.** With a GleanMark account connected, Claude can additionally run knockout searches and read your portfolios, clients and deadlines. This access stays within the limits of your plan.

**If you want to reopen an analysis later, note which tools save.** Four research tools store their analysis in your GleanMark account: prosecution history analysis, TTAB proceeding analysis, Office Action research and TTAB pleading research. All remaining tools are read-only.

**If you need to submit, change or pay for something, the plugin does not do it.** According to the listing, "Nothing is filed, edited, deleted or paid for."